**`tlsTerminate` compared with srt's earlier per-tunnel listener**

`tlsTerminate` in Anthropic Sandbox Runtime (srt) shows several changes from the earlier per-tunnel listener on a supported runtime. The server name passed to `filterRequest` as `sni` is lower-cased. An upload is cut once it has not moved for 300 to 360 s, where the listener cut it 300 s after it began. Under Bun, an HTTP/1.1 request without a `Host` header inside a tunnel is answered `400`, as Node's parser already does.